A developer testing a personal-productivity app attaches a Notion tool server to her Claude requests. She types "how do Notion databases work?", receives a good answer, and sees no tool call. She suspects that the connection is broken.

This is expected behavior for the MCP connector, the beta feature that connects the Messages API to remote Model Context Protocol (MCP) servers. On supported models such as `claude-opus-5-6`, Claude does not call an MCP tool for general knowledge questions about a connected service, so that question is answered directly. A request for the user's own content is different: "what's in my Projects database?" triggers the tool. To check the connection, she should test with a question of the second kind, one that maps to a tool's described capability.